**Q: We run on GCP. What help does the Eon plugin for Claude offer for getting our accounts into Eon?**

Use the `gcp-onboarding` skill. It is one of five skills in the Eon plugin listed in the Claude marketplace, and it guides users through onboarding their GCP cloud accounts to the Eon platform. The listing says its coverage includes viewing existing connections, preparing the GCP environment, and connecting organizations, folders, or projects. All three of those GCP levels are named as things that can be connected. Teams that also have AWS source accounts would turn to the plugin's separate `aws-onboarding` skill for those.